An Enterprise plan user who expects to use skills, plugins or connectors in Claude in Chrome, the browser extension, should check which side panel is showing. On that plan the classic side panel stays in place until an owner turns on the other one for the user. That other panel, where connectors, plugins and skills function, is the Cowork side panel.